A designer who wants to alter one of the product's real buttons or forms in a prototype should ask Claude to make the change. Those components come from the codebase and are placed on the artboard, which holds a single screen, precisely as the code defines them. This is how Claude Design treats real components, whether the team uses a design system or works from Claude Code.